Full-length employee handbooks are the flagship output of an HR document generator. Seeking the best quality, its developer raised Claude Fable 5.1 to the top thinking setting. Now handbooks take a long time to arrive, and some stop partway through a chapter.

The cause is tied to effort, the control for trading off intelligence, latency and cost. At the two highest levels, `xhigh` and `max`, Claude Fable 5.1 can think for longer before it starts writing a long deliverable. The request may therefore run slowly or hit `max_tokens`, the limit on output, before the document is complete. Leave room for long outputs whenever a request uses these levels. It also helps to run the product's evals at `high`, the default, to see whether handbooks need `xhigh` or `max` at all.